**Ten minutes versus a month: how a practice profile matures**

Ten minutes of setup produces a working profile, and a month of use produces one that reads as though the user wrote it personally. That is the expectation set for new users of Anthropic's Product Counsel Plugin, whose practice profile (the file holding their legal review settings) is described as something that learns and improves as the plugins get used. The claim comes from a note Claude is instructed to deliver after writing the profile, as the last message of the cold-start-interview skill in the product-legal plugin of the claude-for-legal repository.